**Phase 0 of the On-Call Kit's weather skill**

Phase 0 of the weather skill in the On-Call Kit (anthropics/oncall-kit) is a cadence guard: a check that decides whether a scheduled firing does anything at all. Because of it, most firings exit after two reads. The weather report routine in `templates/routines.md` supplies the target gaps as placeholders:

```
Its Phase 0
is the cadence guard — target gap {{10 min}} when a page-severity incident
is open, {{60 min}} when quiet — so most firings exit in two reads.
```

Both numbers are template values in braces, to be replaced with a team's own.